A real estate agent's spoken line runs about seven seconds, and he assumes the video must be stretched to ten because he remembers clips coming only in fixed lengths.

According to the QuickDesign skill in the anthropics/claude-plugins-community repository, that limit belongs to legacy Seedance 1.x, which accepts only 5 or 10 seconds. The skill says to always use Seedance 2.0, which accepts every integer duration from 4 through 15 seconds:

`4, 5, 6, 7, 8, 9, 10, 11, 12, 13, 14, 15`

The value `"auto"` is also allowed and lets the model pick. There is no need to round up to "standard" values of 5, 10 or 15, so the agent's clip can be 7 seconds, the tightest fit. One boundary remains if his line gets much shorter: the lower bound is 4 seconds, not 1.